**I tried `view="full"` on `memories.retrieve`, hoping "full" would include previous revisions. Why only one body of text?**

`view="full"` means that `content` is included, and it is already the default for `retrieve`. It has nothing to do with history. In Claude Managed Agents memory stores (public beta), `memories.retrieve` always returns the current head of a memory, meaning its latest state, so it cannot show an earlier one. Past states are served by the version endpoints. Each mutation creates an immutable memory version (`memver_...`), and versions accumulate for the lifetime of the parent memory. In Python, list them with `client.beta.memory_stores.memory_versions.list` and fetch one with `client.beta.memory_stores.memory_versions.retrieve`.